**Can I sprinkle `cache_control` on my biggest content blocks and call it done? (Claude API)**

Plan the placement instead of improvising it. A `cache_control` marker sets a cache breakpoint, and Claude API prompt caching works by prefix match: what can be reused is a prefix that stays byte-stable across requests. Begin by classifying inputs by stability, separating static material from content that changes per request. Next, use an established breakpoint pattern. For agent loops, the robust shape is one explicit breakpoint on the static prefix plus top-level automatic caching for the growing tail. Finally, check for known anti-patterns, including dynamic content above a breakpoint, changing `thinking` or top-level `effort` between requests, and switching models mid-conversation, since caches are per-model.